**No identity provider on my dev box. Can I still see the console?**

*I assumed that the console on my self-hosted Claude Managed Agents server would accept the server API key as a login. How do I get in on the Compose stack?*

The console needs single sign-on (SSO). For a trial, the release includes a mock sign-in provider. Make sure that port 8080 on your machine is free, and then restart the stack from the terminal that you use for `docker compose`:

```bash
export COMPOSE_FILE=docker-compose.yml:docker-compose.oidc.yml
docker compose up --build -d
```

Use throwaway data only, because the mock provider gives an administrator's token to anyone who reaches it. On Docker Desktop that includes the sandbox containers, and under some Docker Engine releases before 28.3.3 it includes machines on your network. Trying the console is optional.